Starting subagents to review its own work is a behavior Anthropic observed in an agentic coding product at higher effort settings such as `xhigh` and `max`. It appeared with Claude Fable 5.2 and was absent from Claude Fable 5.1 on identical tasks. The newer model has no single delegation rate, because tasks and harness shape it. Prompts that invited delegation in a coding product drew ready handoffs from Claude Fable 5.2, while a minimal subagent tool on short tasks was seldom used.